The `estate-and-tax-brief` skill in Anthropic's Claude for Financial Advisors plugin requires a status for every key estate document: the will, trust agreements, powers of attorney and healthcare directives. For each one, Claude reports whether it is "actually signed and executed, not merely on file." The status is taken from the document inventory as the estate platform, for example Wealth.com, reports it. Claude is told never to infer execution from the kind of document it is or from the fact that it appears in the file.